`.editorconfig` in the Anthropic C# SDK (anthropics/anthropic-sdk-csharp) sets CRLF line endings for `.cs` files. Files with LF endings occasionally arrive via codegen; csharpier flags them, and one script repairs them:

```bash
./scripts/format
```

The repository's CLAUDE.md also says IDE churn is best reverted before committing. Its examples are `.sln` header rewrites, added `this.` qualifiers, editor-specific `.gitignore` entries and whitespace-only diffs.